# Runbook review: a teardown step for an MCP tunnel

A colleague submitted this draft for retiring an MCP tunnel, the Claude Platform feature (in research preview) that routes traffic to MCP servers running in a private network:

```text
1. Any engineer on the team opens the MCP tunnels page.
2. Find the tunnel named "wiki-staging" and archive it.
3. If something breaks, bring the tunnel back.
```

**Step 1 names the wrong people.** Archiving a tunnel takes the admin role in the organization. An engineer with the developer role can look at the **MCP tunnels** page and open tunnel details but can't change them, so the runbook should assign the task to an admin.

**Step 2 skips the workspace.** Each tunnel is scoped to a workspace. The operator has to choose the workspace that holds `wiki-staging` in the sidebar's workspace picker before looking for the tunnel's row.

**Step 3 can't be done.** Archiving is permanent, and the tunnel stops accepting connections immediately. Any check on whether agents still need the tunnel belongs before the click.

The revised version:

```text
Owner: organization admin
1. Confirm that no agent still needs the MCP servers behind "wiki-staging".
2. In the Claude Console, open
   platform.claude.com/workspaces/default/resources/mcp-tunnels
3. In the sidebar workspace picker, select the workspace that holds the tunnel.
4. Open the row menu for "wiki-staging" and select Archive.
   Warning: permanent; the tunnel stops accepting connections at once.
```

One more comment for the author: if the aim is only to replace the tunnel token, **Rotate token** on the tunnel's detail page invalidates the current token and issues a new one, without severing cloudflared connections that are already established.